# Worked example: registering a problem once

Suppose Claude, running the `k12-lesson-plan-creation` skill from anthropics/k12-teacher-skills, has a practice problem that must appear in both the lesson plan and the student materials. Claude writes one `lesson.json` with two top-level keys: `shared`, the content registry, and `documents`, the array of pages built from `sections` of `blocks`. The skeleton below elides values and some page fields.

```
{
  "shared": {
    "grade": "…", "subject": "…", "duration": "…",
    "standard_code": "…", "standard_text": "…",
    "p1": {"teacher": "…", "student": "…"}
  },
  "documents": [
    {"id": "student_materials", "audience": "student",
     "sections": [{"heading": "…", "blocks": [
       {"type": "from_shared", "key": "p1", "label": "1"}
     ]}]}
  ]
}
```

The first five fields in `shared` are the lesson identity and are always required. Where they apply, `curriculum`, `prerequisite_standard` and `smps[]` join them. The problem sits under `p1`, a key the author picked; here its value is a faceted object, though a string, a single block or a list of blocks is also allowed.

The `from_shared` block pulls the problem onto the page, and `"label": "1"` makes it a numbered item on one line. The lesson plan pulls the same key, so both pages carry matching content. Within one document each key is pulled only once, and content needed on a single page can simply be written inline.

The name `p1` triggers no special rendering. Only `standard` does: it assembles `standard_code` and `standard_text` into the target-standard callout. A vocabulary list, a misconceptions table or an exit-ticket sort must be composed from blocks by the author.

The file goes in the working folder, and on the Word path the render command copies it beside the documents. A complete filled-in lesson is in `references/example_lesson.json`.